A veterinary clinic's voice assistant speaks whatever text the Claude API returns. Asked about a toxin, it once read out a sentence and a half and fell silent. The developer's patch sends the question to the same model a second time.

The cut-off reply fits a refusal, in which a safety classifier declines the request and the response still arrives with HTTP status 200. Handling it takes two steps.

First, check `stop_reason` before reading the content. If it is `refusal`, throw away any partial output. Then present the `explanation` from `stop_details`, or a message of the app's own, which is needed anyway because `explanation` can be `null`.

Second, choose how to retry on another model: server-side fallback (beta), client-side fallback in the SDK (beta), or a hand-written retry. The patch is unlikely to help, since the same model usually declines the same request again.